Two scheduled runs in Claude Managed Agents fail to create a session: one hits a rate limit, and the other relies on a subagent that was archived. Only the second error is non-recoverable, so only that deployment pauses automatically and emits `deployment.paused`; an archived or missing environment would have the same effect. The details of either failure are in `error.type` and `error.message` on the fetched deployment run. Both failures are reported by the same webhook, `deployment_run.failed`.